A two-person travel startup has an agent that checks ferry timetables on operators' websites. It does this by looking at pictures of an entire desktop, although every task it performs happens on a web page. Tomás, the engineer, wonders whether the agent could read the page itself.

Anthropic's browser use tool, `browser_toolset_20260801`, addresses this case. If an agent only needs the web, the toolset lets it read a page directly instead of working from pictures of a whole desktop. It works inside the viewport of a browser that the developer's application hosts, where it reads the accessibility tree, elements, forms and tabs.

The condition matters: this applies to agents whose work stays on the web, as the ferry agent's does. Tomás would host the browser in his application and use this client toolset from an API account. Screenshot-and-click control remains available in it.